**Scope of Anthropic's guidance on training-data privacy requests**

Anthropic's Privacy Center article "Privacy rights requests relating to Anthropic's training data" applies to Anthropic's consumer products. These include plans such as Claude Free, Claude Pro and Claude Max, and the coverage extends to cases where an account on one of those plans uses Claude Code. Commercial products, such as Claude for Work and the Anthropic API, fall outside this article and are dealt with in a separate one.